Some remote MCP servers need details supplied at the moment of connecting to Claude, either a custom URL or OAuth client credentials. Claude has an authentication type for that case, and access to it goes through Anthropic: the developer writes to `mcp-review@anthropic.com`. The type is named `custom_connection`, which sets it apart from `oauth_dcr`, `oauth_cimd`, and `none`, the types supported by default.